At a beekeeping supply shop, customers who opened a chat this morning still get replies, although the assistant no longer checks hive-frame stock. Customers arriving now cannot open a chat at all. The assistant is built on Claude Managed Agents (beta) and reads stock through a Model Context Protocol (MCP) server, an external tool service declared on the agent.

This split is what happens after an organization admin turns off the MCP connector in the Claude Console. Creating a session fails whenever its agent has MCP servers, which explains the new customers. Existing sessions continue without their MCP tools, which explains the morning chats. The developer can check the older sessions' events: at the start of each turn, each one emits an `mcp_connection_failed_error` for every MCP server. That error type also covers unreachable servers, so the admin should confirm the setting. Amazon Bedrock does not have this Console setting.